**`/api/ds/query` fields for InfluxDB, Elasticsearch and CloudWatch**

Grafana's `POST /api/ds/query` runs datasource queries whose fields depend on the datasource type. For `influxdb`, the grafana-api skill reference in Anthropic's claude-tag-plugins repository lists `query` (InfluxQL) or `rawQuery`, with Flux using `query` and `queryType: "flux"`. For `elasticsearch`, the fields are `query` (Lucene), `bucketAggs`, `metrics` and `timeField`. For `cloudwatch`, they are `namespace`, `metricName`, `dimensions`, `statistic`, `region` and `queryMode`.